**Why a scheduled slash command arrived as text in Claude Code**

If a command you scheduled showed up for Claude as ordinary text and nothing executed, check what type it is. Built-in commands like `/clear`, `/model` and `/permissions` behave that way, and so do MCP prompts like `/mcp__github__list_prs`. The same happens to a skill carrying `disable-model-invocation: true` (the bundled `/verify` skill is one), and to a skill that a `Skill` deny rule or a `skillOverrides` setting withholds from Claude. This is how scheduled fires of `/loop` work in Claude Code.